**Q: If I never pass `--format`, `ant` just prints JSON for everything, right?**

Only for some commands. In the `ant` CLI for the Claude API, the default depends on what the command does and where its output is headed:

| Command | Default output |
| --- | --- |
| Creates or modifies a resource | `auto`, which prints indented JSON |
| List or retrieve, writing to a terminal | The interactive explorer |
| List or retrieve, piped | Indented JSON |

The explorer is a terminal interface for folding and searching a response. So `ant models list` typed at a prompt opens it, while the same command piped into another program emits indented JSON. Passing `--format` overrides either default:

```bash
ant models list --format json
```